**I run a small shop and someone told me the Local Falcon plugin for Claude only pulls data from Google Maps. Is that right?**

No, its coverage is wider than Google Maps. According to the Local Falcon listing in the Claude marketplace, the plugin gives Claude access to real-time local search data from three kinds of places: Google Maps, Apple Maps, and AI search platforms. Google Maps is one of them, but Apple Maps is named alongside it, and so are AI search platforms as a group. The listing's exact phrase is "real-time local search data across Google Maps, Apple Maps, and AI search platforms", so both the real-time claim and the range of coverage come from Local Falcon's own description on that page.